**Q: I figured prompt caching only ever lowers the price. Why would my first cached request on Claude Mythos 5.2 cost more than a normal one?**

Writing to the cache is priced above ordinary input, and the savings come from the reads. On Claude Mythos 5.2, base input is $8 per million tokens (MTok). A write to the 5-minute cache is $10 / MTok, a write to the 1-hour cache is $16 / MTok, and a cache read is $0.20 / MTok, or 2.5% of base input. For 200k tokens, that means $1.60 uncached, $2.00 for a 5m write, $3.20 for a 1h write and $0.04 per read. The 2.5% read rate doesn't carry over to every Claude model.